Write tools in Claude's Microsoft 365 connector, once an admin enables them for a work or school organization, let Claude:

- Draft, send, and organize email, including categories, inbox rules, and automatic replies.
- Create, update, and delete calendar events, and send invitations to attendees.
- Create and update files in OneDrive and SharePoint.
- Send a Teams chat message, post or reply in a channel, or start a new chat.

They are subject to per-user limits. Attachments aren't currently supported, so Claude can't send, forward, or draft emails with attachments.